"Absent is not zero" is a rule that command-center pages in the Claude for Manufacturing plugin follow, detailed in `absent-is-not-zero.md`. Any part of a page that has no data says so. The plugin distinguishes three cases: the statement "no open corrective actions in this window," an empty heading, and the statement "we could not read the quality library." Each differs from the other two.